With no earlier job post, interview guide or offer letter to compare against, asking a user which missing parts to add would have no object. So when Phase 2 comes up empty, Claude leaves out that merge question and writes from scratch, taking the reference file for the current phase as the complete template. The job-post-builder skill in Anthropic's Small Business plugin sets out this path.